"Stop polling when it says done" was the first rule in a veterinary clinic scheduler's background worker, and the worker hung forever the night a memory rebuild broke. The rebuild is a dream, a research-preview job in Claude Managed Agents that turns a memory store and past sessions into a new, tidier store. Its `status` has five values, and three of them are final:

- `pending`: created and waiting in the queue.
- `running`: the pipeline is at work, and `usage` changes as it goes.
- `completed`: finished successfully, with the new memory store in `outputs`.
- `failed`: the run ended with an error.
- `canceled`: the run was canceled.

A worker that waits only for `completed` never exits on `failed` or `canceled`. The safer condition is to keep waiting while the status is `pending` or `running` and treat the other three as terminal.